Amara is designing a patient intake service on the Anthropic API, in a HIPAA-ready API organization. Her plan involves measuring prompt size, listing models, administering the organization, supporting audits and letting Claude operate a screen, and she needs to know which pieces her agreement includes.

Five matching API features are covered as Eligible Services under Anthropic's Business Associate Agreement (BAA) on a HIPAA-ready API organization: the Token Counting API, the Models API, the Org Management API, the Compliance API and Computer Use. This coverage applies to versions of the BAA accepted after 4/1/26, so Amara should confirm when her organization accepted its BAA before relying on it. Not all API features are covered, which makes it worth checking any other feature she adds.